**Briefing: The Conceptual Seed in Anthropic's algorithmic-art Skill**

**What it is.** The algorithmic-art skill in the anthropics/skills GitHub repository guides Claude in creating generative art with p5.js. It contains a step titled "deducing the conceptual seed", marked as critical, that falls before the algorithm is implemented. Claude is instructed to identify the subtle conceptual thread in the user's original request.

**What is done with it.** The concept becomes a "subtle, niche reference embedded within the algorithm itself", one that is "not always literal, always sophisticated". It is woven invisibly into the parameters, the behaviors and the emergence patterns of the piece.

**How it relates to the philosophy.** By this point Claude has already written an algorithmic philosophy, a computational worldview shaped by six essential principles, which are algorithmic philosophy, process over product, parametric expression, artistic freedom, pure generative art and expert craftsmanship. The two ingredients have different jobs. According to the skill, the philosophy provides the computational language, while the deduced concept provides the soul. The p5.js implementation starts once both are established.

**How visible it should be.** The reference must be refined enough to enhance the work's depth without announcing itself. Two audiences are imagined: someone familiar with the subject should feel the reference intuitively, while others simply experience a masterful generative composition. To illustrate, the skill tells Claude to think like a jazz musician quoting another song. Only those who know will catch the quotation, but everyone appreciates the generative beauty.